When injected video does not appear in a Zoom Video SDK session on Windows, the Zoom plugin's Send Raw Video example (in anthropics/knowledge-work-plugins) points to one missing step. Registering a custom video source with `setExternalVideoSource()` has to be followed by starting video, since starting is what fires the source's `onStartSend` callback. The fix the example gives is to add `videoHelper->startVideo()` after the registration, as its `StartVirtualCamera()` function does:

```cpp
// Start video (this triggers onStartSend)
videoHelper->startVideo();
```